# How to return a web image from a TypeScript tool in the Claude Agent SDK, with error handling

This recipe builds a custom tool, defined with the Claude Agent SDK's TypeScript `tool()` helper, that downloads an image and hands it to Claude.

1. **Download inside the handler.** An image block has no URL field; the picture travels inline as base64. The handler has to fetch the URL itself and read the bytes.
2. **Check the response.** When `response.ok` is false, return a text block with the status and set `isError: true`.
3. **Encode the bytes.** Read them into a `Buffer`, take the MIME type from the `content-type` header with `image/png` as the fallback, and call `buffer.toString("base64")`.
4. **Wrap everything in `try/catch`.** A network error then produces a message you wrote. In a tool that parses JSON, the same `catch` covers invalid JSON.

```typescript
import { tool } from "@anthropic-ai/claude-agent-sdk";
import { z } from "zod";

tool(
  "fetch_image",
  "Fetch an image from a URL and return it to Claude",
  { url: z.string().url() },
  async (args) => {
    try {
      const response = await fetch(args.url);
      if (!response.ok) {
        return {
          content: [{ type: "text", text: `API error: ${response.status} ${response.statusText}` }],
          isError: true
        };
      }
      const buffer = Buffer.from(await response.arrayBuffer());
      const mimeType = response.headers.get("content-type") ?? "image/png";
      return { content: [{ type: "image", data: buffer.toString("base64"), mimeType }] };
    } catch (error) {
      return {
        content: [
          {
            type: "text",
            text: `Failed to fetch data: ${error instanceof Error ? error.message : String(error)}`
          }
        ],
        isError: true
      };
    }
  }
);
```

Step 4 is not what keeps the query alive. The SDK's in-process MCP server already catches uncaught throws and returns them as error results, so the agent loop survives without it. The `catch` controls the wording that Claude reads.